A bowling alley's league software is written in C#, and its maintainer wants Claude to total pins with a function while output flows to the lane display. Two things are unclear: where the function list goes, and how to read the live response.

The C# SDK's tool runner (beta), which executes tools when Claude calls them, takes the request parameters as its first argument and the tools as its second. Calling `runner.Streaming()` returns a nested async sequence, with one inner stream for each API call, so two `await foreach` loops read it. Here `calculateSumTool` is an addition tool defined elsewhere in the app:

```csharp
var client = new AnthropicClient();
var runner = client.Beta.Messages.ToolRunner(
    new MessageCreateParams
    {
        Model = Model.ClaudeOpus5_6,
        MaxTokens = 1024,
        Messages = [new BetaUserMessageParam { Content = "What is 15 + 27?" }],
    },
    [calculateSumTool]
);

await foreach (var stream in runner.Streaming())
{
    await foreach (var streamEvent in stream)
    {
        Console.WriteLine(streamEvent);
    }
}
```